**`OpenTelemetryRequestOptions` for a single Messages call in Java**

`OpenTelemetryRequestOptions` carries tracing options for one call made with the Anthropic Java SDK. Its builder has `conversationId(...)`, which sets a conversation ID for OpenTelemetry tracing. The built object is passed to `openTelemetry(...)` on `RequestOptions.builder()`, and the `RequestOptions` becomes the second argument of `client.messages().create(...)`, after the message parameters.

```java
var message = client.messages().create(params, RequestOptions.builder()
    .openTelemetry(OpenTelemetryRequestOptions.builder().conversationId("conv_42").build())
    .build());
```